A fleet deployment of Claude Desktop for Claude for Government has two parts, and both travel through the agency's device management system, such as Intune, Configuration Manager, or Jamf. One part is the app installer. The other is the configuration profile, the set of managed keys that tells the app where to reach Claude for Government. The IT administrator pushes both. Because the management system installs the app with elevated rights, end users need no administrator rights to install it.